Deliverable length and conversational verbosity are separate matters on Claude Opus 5. Files the model writes to disk, such as reports, Markdown documents and summaries, are often longer than on prior models. A product that includes Claude-authored documents should add an explicit length calibration for them:

```text
Match the length of written documents to what the task needs: cover the substance, but do not pad with filler sections, redundant summaries, or boilerplate.
```